Pricing under Linked billing, the Claude API beta that lets customers pay for usage inside a developer's product, follows the party that pays. For a customer-paid request, Anthropic applies the customer's own rates and bills the customer's Claude organization. The developer's organization isn't charged for that request. The Linked Billing Beta Terms, at https://www.anthropic.com/legal/linked-billing-terms, set out how customers are charged.